**Can someone show me real prompts for adding a feature with Claude Code?**

This sequence adds a document conversion tool to an existing project. It has three messages: read, plan, implement.

```
> Read the math.py and document.py files

> Plan to implement document_path_to_markdown tool:
1. Create a function that:
- Takes a file path parameter
- Validates the file exists
- Determines file type from extension
- Reads binary data from file
- Leverages existing binary_document_to_markdown function
- Returns markdown string
2. Add appropriate documentation
3. Register the tool with MCP server
4. Add tests

> Implement the plan
```

The first message supplies context, and the second asks for a plan against numbered requirements rather than code. After the third, Claude Code creates the function, updates the necessary files, writes tests, and runs the test suite to verify that everything works.